**Governing autonomous agents like people**

Claude Tag is among the tools with which agents that hold their own accounts and run multi-day workstreams already operate inside Anthropic and other organizations, according to Anthropic Deputy CISO Jason Clinton. His CISO guide to agentic AI says such agents need to be governed the way people are: through identity, least privilege, monitoring, and an insider-risk program that can respond in minutes. Clinton adds that organizations which build this capability now, on low-risk agents, will be ready to say yes when high-autonomy use cases arrive.